**Memory tool on a host with no lasting disk**

*My backend runs in short-lived containers whose disks are wiped. Claude's memory tool talks about files under `/memories`, so I suspect it's unusable for me.*

You can use it. Memory lives entirely in your application, and you choose where and how the data is kept. `/memories` is a path prefix that your handler, the code that runs Claude's memory requests, translates to real storage. A per-user directory is one possible mapping and keys in a database are another, so `/memories/refund_policies.xml` can be a database key that outlives any container.

One rule applies whichever backend you pick: restrict every operation to `/memories` and reject paths outside it. This safeguard is called path traversal protection, and your handler is responsible for it.